`com.anthropic.errors` is the package where the Anthropic Java SDK keeps its typed exceptions for the Claude API. `AnthropicServiceException`, `RateLimitException` and `NotFoundException` are three examples, and the package holds others as well. It is separate from the client packages and the `com.anthropic.models` packages, so exception classes get imports of their own.

```java
import com.anthropic.errors.AnthropicServiceException;
import com.anthropic.errors.RateLimitException;
import com.anthropic.errors.NotFoundException;
```